**`onAudioData` without a speaker userId (Zoom RTMS SDK)**

`onAudioData` in the Zoom RTMS SDK delivers metadata that lacks the speaker's userId when the app uses AUDIO_MIXED_STREAM, the mode in which all audio is combined. The Zoom plugin's RTMS troubleshooting guide offers two fixes. The first identifies speakers through a separate event:

```javascript
client.onActiveSpeakerEvent((timestamp, userId, userName) => {
  console.log(`Current speaker: ${userName}`);
});
```

The second switches to AUDIO_MULTI_STREAMS, which provides per-participant streams:

```javascript
client.setAudioParams({
  dataOpt: 2  // Per-participant streams
});
```